# Troubleshooting: changing what Claude for Android can access

**You chose "Don't allow" and now want the feature.**
Claude for Android asks for permission in context, explains why it needs the access, and offers Allow once, Always allow, or Don't allow. Declining leaves the other capabilities usable. To reverse the choice, open your device's Settings > Apps > Claude > Permissions, select the permission under **Not allowed**, and set it to "Allow only while using the app" or "Ask every time".

**You granted access and want to take it back.**
In the same Permissions screen, open the item under **Allowed** and choose "Don't allow", which removes the permission. You can do this at any time.

**You haven't been asked for a permission.**
Claude requests a permission only when a specific feature, such as location or calendar access, needs it. Members of Team or Enterprise plans can't access the location tool at this time.

**You are looking for the health permissions.**
They are managed separately from other app permissions. Go to Settings > Apps > Health Connect > App permissions > Claude, where you can modify which data types you share whenever you like.

**Data from a wearable or fitness app is missing.**
Claude gets health data through Health Connect, the Android platform that gathers information from apps and wearables like Fitbit, Samsung Health, and Google Fit in one secure location. Claude can see data from any app connected to Health Connect, so check that yours is connected. Confirm eligibility too: health features are in beta, on Pro, Max, and Ultra plans only, on Android 14 or later, for users in the US.